`https://platform.claude.com/docs/en/about-claude/pricing.md` is the address of the Claude Platform Pricing page. What it supplies is current pricing for the Claude API, stated per million tokens and given for input and for output. An agent can read it with a web fetch tool or `curl` when the Claude Platform docs MCP server is unavailable, since the `.md` URL returns Markdown.